A new data engineer at a game studio, Mei, finds data from Anthropic arriving in one of the studio's cloud buckets. She asks her team who owns that bucket and why more than one project seems to feed it.

What she is looking at is External Storage, which the Claude API represents in beta as a `BetaExternalStorage` object. It is a storage bucket in the organization's own cloud account, so it belongs to the studio's account rather than Anthropic's. Anthropic writes inference data to it from each Workspace that it is attached to. If two Workspaces are attached to the same External Storage, inference data from both goes to that bucket.

To give the bucket a label that explains its shared role, Mei can call Update External Storage, `POST /v1/organizations/external_storage/{external_storage_id}`, with a new `display_name`. The call returns the `BetaExternalStorage` object.